Reviewers keep rejecting pull requests on a Claude-based code-review bot because each quality run adds regenerated HTML and piles of conversation logs to the diff. The developer's workaround has been to commit nothing at all, so the test set lives only on his machine.

The recommended choice at the end of the claude-api skill's `/claude-api build-eval` workflow handles this split. It commits the runner, the inputs, the grader and the `.claude/hillclimb/<flow>/` directory minus `traces/`, the folder of per-case transcripts. It also adds these lines to `.gitignore` so derived and bulk output stays out of the repo:

```
**/traces/
report.html
state.json
trajectory/
```

Everything needed to rerun the eval goes into version control, and the generated report, transcripts and other run output no longer show up in review.